Anthropic Human Review and Enterprise Frontier Safeguards (EFS) never run together on a Claude Platform on AWS workspace. Human Review means that a small, specialized team at Anthropic looks at prompts and responses. EFS, which is in beta, always has it off, and the Claude Console disables it for the workspace at the moment you save the EFS settings. That team stops reviewing the workspace's new prompts and responses once the change takes effect. Safety Cases, which Anthropic delivers to your bucket for your team to read, then become your organization's job to review.